A volunteer at a community food pantry has a list of foundations but cannot tell which ones actually give to groups like his, or how large a request would be sensible. He has no budget for research.

Anthropic's Small Business plugin covers this in the grant-rfp-writer skill. Its reference file `opportunity_sources.md` points to foundation directories, naming Candid and equivalents, as one place to look for grants. It then notes that foundation 990s are public and show exactly whom a foundation funded, for how much, and for what. The file calls this "the highest-signal free research available in the nonprofit space."

Those three details match the volunteer's questions. By reading a foundation's 990s he can see whether past recipients resemble his pantry, what amounts they received, and which purposes the money supported.